**Which store sits at `/mnt/memory/shopper-preferences`?**

The path `/mnt/memory/shopper-preferences` appeared in the Claude Cookbook's shopping-assistant walkthrough from April 24, 2026, where the session reported `Mounted at /mnt/memory/shopper-preferences`. Claude Managed Agents exposes an attached memory store, a container of text files kept between sessions, under `/mnt/memory/{store-name}` in the agent's environment. Behind that particular path was the store holding one customer's shopping preferences, which had been given the name "Shopper Preferences". Memory stores belong to the public beta, and the API may change before general availability.